**Memory store or Dreaming: when to use each**

A memory store, the persistent filesystem a Claude Managed Agent reads and writes, is what the "Agents that remember" workshop (Code with Claude 2026) recommends when the agent needs to carry state across sessions right now. Dreaming, the batch job that reads transcripts and writes a new store, is recommended in two situations: when you want an agent to reorganize its memory store to make it more effective, or when you have additional transcripts you want the agent to remember from.